The unified Claude beta, Anthropic's single place for chat and Cowork, is available on three surfaces: web, desktop and mobile. It is offered to Team and Enterprise organizations. When Anthropic announced it on October 8, 2026, three groups were excluded. The beta wasn't yet available to organizations that use HIPAA, to those that use customer-managed encryption keys (CMEK), or to those that use zero data retention (ZDR).